**What do I actually get by sending a beta header? Is it like pinning an API version?**

What you get is early access. On the Claude API, beta headers let you use experimental features and new model capabilities before they become part of the standard API. Sending one opts your requests into something that the standard API doesn't include yet.

Claude Managed Agents is a concrete case. The Managed Agents API, including its prebuilt self-hosted workers, is in beta on the Claude API and on Claude Platform on AWS for all models. The header value it requires is `managed-agents-2026-04-01`. The value contains a date, but its stated purpose is to give you access to the Managed Agents beta.